Claude Duet is an app in which Claude works as a proactive agent, and Anthropic's changelog entry of October 21, 2026 listed four things that Claude does in it. It brings the user what needs their attention. It does the tasks the user hands it. It keeps going after the user steps away. It can also take action in the apps the user has connected. The app was announced as a research preview.